**Playbook side in the Commercial Counsel plugin**

Playbook side is a question the Commercial Counsel plugin in Anthropic's claude-for-legal repository asks early in setup. A sales-side playbook applies when you sell your product or service: you are the vendor, usually on your paper. A purchasing-side playbook applies when you buy from vendors: you are the customer, usually on their paper. A team can also choose both. The answer matters up front because it flips nearly every playbook position, including liability caps, indemnity direction, termination rights and IP ownership.